**Four mistaken beliefs about Safety Case responses**

Teams on Enterprise Frontier Safeguards, which is in beta, can answer a Safety Case (Anthropic's request to investigate a set of messages) by writing a JSON response file under `review-responses/` in their Case bucket. Anthropic keeps the Safety Case's status in its own file under `review-cases/`. These assumptions about that exchange are wrong.

**"Anthropic has to read our file before the deadline."** The limit is 7 calendar days, and it applies to the act of writing. Put a valid file in place within that period and it counts, even when Anthropic reads it later. The word *valid* matters: the guarantee covers a file that meets the rules.

**"A successful upload is our receipt."** The upload shows only that the object is in the bucket. Confirmation comes from the Safety Case file after Anthropic rewrites it: look for `status.reason.type` with the value `responded`.

**"A `null` reason means our response vanished."** A closed Safety Case file can carry `null` in `status.reason` while Anthropic has the response. The value proves nothing about loss. On Claude Platform, the Safety Cases API always gives a reason, so look there.

**"Uploading again will reopen the Safety Case."** Closing is permanent. Nothing moves a closed Safety Case back to `open`, and Anthropic ignores any response file written after the close. Re-uploading because of a `null` reason, or to revise a finding, has no effect at that point.